**Q: I'm sketching the state layer for our Android app on Zoom's Video SDK. People drop off, come back, switch devices, start sharing. Any advice on how to model all that?**

The Zoom plugin's Video SDK Android preflight runbook, found in `anthropics/knowledge-work-plugins`, gives three recommendations for event and state handling.

First, key your participant state by user and session IDs. Second, reconcile the subscribe and unsubscribe transitions for each kind of stream: video, audio and share. Third, handle reconnect events and device-change events as first-class state transitions, so that they have a proper place in your state model alongside the other transitions.

These fit with an earlier check in the runbook, which asks you to verify that UI and state are driven by session events rather than meeting semantics.